# `behavesAs` in Claude Desktop `inferenceModels` entries

`behavesAs` is a field that entries of the managed configuration key `inferenceModels` began accepting in Claude Desktop v4.29.0 (2026-10-27). It names the Claude model behind a Model ID that Claude Desktop cannot identify, for example a gateway alias. That ID then gets the named model's effort levels and limits. The field has a side effect: once any entry sets it, sessions that Claude Desktop starts no longer read a person's own `modelPicker` setting from Claude Code's settings.